A technical writer's assistant app connects to a Model Context Protocol (MCP) server that shares a folder of chapter files. When she selects the whole folder, only one chapter reaches the model. The app's developer finds that his code takes the first item of the reply and discards the rest.

His assumption of one request, one item, is the bug. In the MCP 2026-07-28 specification, a server MAY return multiple resource contents in response to a single `resources/read` request, the request that retrieves a resource by its URI. Reading a directory resource is a case where this can happen: the server could send back the contents of several files.

The fix is to loop over every item in the result's `contents` array. Returning several items is permitted and not required, so the client should handle one item as well.